Remove Plugin Installation Setting has a rate limit of 60 requests per minute per organization. The endpoint, `DELETE /v1/organizations/plugins/{plugin_id}/installation_settings/{target}`, does not have that allowance to itself: the limit is shared by all Plugins API requests that create, change, or delete something. Other Plugins API writes made by the same organization count against the same 60. The Plugins API is available to Claude Enterprise organizations only.